`Compress-Archive` in Windows PowerShell 5.1 can write backslash paths into a zip, and Claude for Government rejects a plugin upload with such paths. Paths inside the zip must use forward slashes, which File Explorer's **Compress to ZIP file** produces. A zip with everything wrapped in one top folder, the result of zipping the plugin folder or downloading a repository as a ZIP, works too, provided the plugin holds no dot-prefixed files beyond the permitted ones such as `.claude-plugin/`.